A production scheduler keeps inheriting delivery promises that the floor cannot meet. She wants the date tested before a price goes out.

The quote-build skill in Anthropic's Claude for Manufacturing plugin does this in Step 7. Claude reads the planning export and answers whether the requested date is achievable given work already committed, plus material and outside-processing lead time. Work content is setup plus run hours by work center, taken from each operation's winning rung (the best available basis on the skill's hours ladder), and the check names that basis.

If the date cannot be met, the skill says so and gives the earliest date that can. It warns that "Quoting a date the shop cannot hit is how a plant loses a customer twice." Without a planning export, the quote carries a stated lead time with an explicit **"not checked against shop load"** caveat.